**Q: Looking up a project by name in Claude is harmless under CMEK, right? Everything typed after setup should be under our Claude Enterprise key.**

Not everything is. Some searches send the typed terms in the request URL, so those terms might be recorded in logs outside your customer-managed encryption key (CMEK). This includes search boxes that look up items such as projects, artifacts, or members by name, on the web and in the apps. Chat search does the same in Claude for iOS earlier than 1.260916 and Claude for Android earlier than 1.261123; updating those apps keeps chat search terms out of the URL.

Preserved records are another exception. Anthropic can preserve specific records in three narrow cases, and those aren't encrypted with your key.